A climbing gym's staff tool shows a countdown next to temporary route sheets. Its TypeScript code decides that a sheet is temporary whenever the file object contains an expiry field at all. After the team removed an old header from its requests, permanent sheets started showing countdowns too.

The field is `expires_at`, which Claude Platform's Files API uses to report when a file expires. Requests that send the old beta header `files-api-2025-04-14` receive it only when an expiry was set. The Files API is now out of beta, and with `client.files` and no beta header (SDK 0.119.0 or later), a file with no expiry has `expires_at` equal to `null`. The check should look at the value on `uploaded`, the object that `client.files.upload` returns:

```typescript
if (uploaded.expires_at !== null) {
  console.log(`Expires at: ${uploaded.expires_at}`);
}
```